Rerunning the same install command straight after it fails is the wrong move on a first deployment of a self-hosted Claude Managed Agents Helm chart to Kubernetes. The failed release needs to be cleared away before you try once more. The order is therefore the failed `helm install`, then `helm uninstall` for that particular release, and then a new `helm install`.